The AI Fluency for pK-12 Train the Trainer kit on Claude Academy rests on one argument: educator voice belongs at the center of decisions about AI. The course reasons that AI is changing education right now, and that choices made today will shape classrooms for years. Educators need to be present for those choices because they are closest to the impact, and because no algorithm can replicate the relational, human work at the heart of teaching.